**Writing the retry branch for a resumed Claude turn**

Retry logic needs to separate passing failures from ones that require a change. Treat a 429, any 5xx status, an `error` event in the stream, and a response that never shows up as passing: repeat the request with the resumption token it already had. A 529 coded `resumption_token_check_unavailable` belongs in this group. Route a 400 whose code starts with `resumption_` to the specific fix for that code, and send `thread_` codes to the steps for thread errors. These rules govern resuming requests in Resumable Messages, which is in beta.